Good Practice (GxP) expectations and 21 CFR Part 11 are two sets of requirements described in Anthropic's Enterprise AI Transformation Guide for Life Sciences. According to the guide, software that supports regulated development and manufacturing must meet GxP expectations, and for electronic records and signatures it must meet 21 CFR Part 11. In practice, the guide says, that means validated systems, controlled changes and complete audit trails.